**New to MCP here. Is anyone in the community looking at audit logs for tool calls and compliance evidence?**

Yes, the Model Context Protocol (MCP) Enterprise Interest Group covers this in its audit, observability and compliance scope. It explores standardized audit trail formats for MCP tool invocations, integration with enterprise SIEM (security information and event management) and observability platforms, and evidence generation for the compliance frameworks SOC 2, HIPAA, GDPR and the EU AI Act. Sector-specific patterns are included too, such as handling protected health information (PHI) and data flows scoped by a business associate agreement (BAA) in healthcare environments. Note that this is exploration of requirements: concrete specification changes go through the appropriate Working Groups.